**The Protocol Completion Menu**

The Protocol Completion Menu is a fixed prompt in the clinical-trial-protocol skill from Anthropic's anthropics/healthcare repository. After Step 4 completes successfully, the skill tells Claude to pause, display the exact menu without improvising or creating alternative options, and wait for the user's selection. The options read:

```
1. 📄 Review Protocol in Artifact - click on the .md file above

2. 📄 Concatenate Final Protocol (Step 5)

3. ⏸️  Exit and Review Later
```

Choosing the first option pauses so the user can open the section files.